"The new deployment won't see real traffic until we switch over, right?" A developer at a museum asks this while planning to bring up a replacement next to the deployment that carries Claude's calls to the collections database. The goal is a different certificate setup.

The assumption is wrong for an MCP tunnel in Claude Enterprise. A certificate option change runs a second install with the new option alongside the first, and while both are connected, either one can receive any request. A curator's lookup might go through the old install or through the new one.

The overlap also matters for capacity, because both installs count toward the tunnel limits. Plan for the total across installs: more than three tunnel clients, meaning pods and hosts together, can get one refused.